Before a board meeting, Rafael, operations director at a behavioral health nonprofit, needs a deck, a written report and some visual mockups. His organization uses Claude Enterprise with HIPAA compliance activated and Anthropic's Business Associate Agreement (BAA) accepted, and he has spotted newer Claude tools that seem suited to each piece.

Those tools are Claude Slides, Claude Docs and Claude Design. All three are in beta, and none is covered under Anthropic's BAA. His organization's acceptance of the agreement does not extend to them. If Rafael wants the material to stay under the BAA, he can prepare it with eligible core chat features instead. Chat is eligible, Artifacts are eligible in chat only, and File creation & code execution is eligible excluding network access and external sites.